**Q: Our Foundry admin chose "Hosted on Anthropic" for the Claude deployment. We still connect through Microsoft, so where do the prompts end up?**

They go to Anthropic. Claude deployments in Microsoft Foundry that are Hosted on Anthropic send prompts and completions to Anthropic's own infrastructure for inference. Claude Desktop on third-party (3P) mode still sends conversation content only to the inference endpoint you configured, but the inference work for this hosting option happens on Anthropic's infrastructure.

The alternative, Hosted on Azure, runs inference in an Anthropic-operated service on Azure infrastructure. The option is chosen when the model deployment is configured in Foundry. Under either one, Anthropic acts as an independent processor for Microsoft, and Anthropic's data use terms apply.